**We run a Claude Managed Agents session from a C# scheduled task at 3 a.m. What should my approval callback return when there's no human around?**

Return a denial. In Managed Agents (beta), a tool call can pause until your client confirms it, and the function that decides, say `Approve(name, input)`, is code you write. It normally either asks a person or applies a rule of your own. When nobody is watching the run, deny the paused call. Whatever the setup, never write a version that allows every paused call, such as a body of `return true;`.

Your boolean then becomes the confirmation's `Result`:

```csharp
bool allowed = Approve(call.Name, call.Input);
await client.Beta.Sessions.Events.Send(session.ID, new()
{
    Events = [new BetaManagedAgentsUserToolConfirmationEventParams
        { ToolUseID = call.ID, Result = allowed ? "allow" : "deny" }],
});
```